Wanting model names to look the way Amazon Bedrock writes them, a developer on a tabletop-miniatures shop's painting-guide agent plans to type `us.anthropic.` in front of the model ID in every agent definition. A self-hosted Claude Managed Agents server on the `bedrock` provider already adds that text.

The setting responsible is `inference.model_id_prefix` (`CMA_INFERENCE__MODEL_ID_PREFIX`), the text that the server places before each model ID. It applies to `bedrock` only, and its default follows `inference.api`, the setting that chooses which Amazon Bedrock API carries the calls. Normally the default prefix is `us.anthropic.`. When `inference.api` is `messages`, the default becomes `anthropic.`.

The hand-typed prefix is therefore unnecessary. If the shop needs different leading text, the developer sets `inference.model_id_prefix` once in the server's settings file and restarts the server. A later move to `messages` changes the default prefix unless the setting holds an explicit value.